A Salesforce administrator at a commercial insurance broker gets a message from the head of sales: "Can we get our Salesforce accounts into Claude?" He has admin rights in Salesforce but does not know where the request begins.

It begins with him. To install Salesforce in Claude, the plugin that Salesforce built to bring its data and workflows into Claude, an admin on the organization's Salesforce account fills out the access request form through AgentExchange. Admins receive an acceptance email that links to a Salesforce help article with setup instructions, and he needs to complete those instructions. Once that is done, a Primary Owner or Owner of the Claude organization can enable the plugin. The beta is offered on all paid Claude plans to organizations Salesforce approves, and eligibility requires access to the latest Sales Cloud enterprise edition.